**Q: I know the Claude Enterprise Admin API won't remove members with administrative roles. Presumably sign-out skips owners and admins as well?**

Sign-out is broader than removal. With a `write:members` key, the beta request `POST /v1/organizations/users/{user_id}/sign_out` works on everyone except your organization's primary owner. That covers owners, members with the `membership_admin` role, and members whose custom roles include the permission to manage owners. Owners and the primary owner have the same reach through **Sign out everywhere** on the Members page in claude.ai, though an owner can't use it on their own account.

Only the role held in your organization matters. A member who is the primary owner of some other organization can be signed out by you.